A café owner spent her morning finding espresso grinders and now has six product pages open. She would like Claude to use those exact pages, and she does not want to bring each one to the front in turn.

Claude in Chrome, the browser extension for paid plan subscribers, has a designated tab group for this. A tab group is a set of browser tabs kept together, and tabs that are already open can be dragged into Claude's group. A banner highlights the group of tabs that Claude is active in, so she can see where it is working.

After she drags the six grinder pages in, Claude can read and work across all tabs in the group simultaneously, with no tab-switching required. She then asks for the specs to be compared in a Google Doc.